**When half a test case spills out of its code block**

A markdown review file for a Claude application's eval can break on a case that contains its own line of backticks. If the block was opened with three backticks and the case includes a three-backtick line, the block ends there and the remainder of the case falls outside it. The fix is to find the longest backtick run in that case's text and open and close the block with more than that number, so a run of four calls for a fence of five or more.